Your reviewers need permissions that you assign by hand before they can work on Safety Cases in your own Cloud Storage bucket under Claude Platform's Enterprise Frontier Safeguards (EFS) beta. Keep the grants narrow. Create access should cover only `review-responses/`. Read access should cover that folder plus `transcripts/`, `review-cases/`, `review-summaries/`, and `review-notices/`, all inside the folder named after your Anthropic organization ID. Applying the EFS setup file doesn't provide any of this, so the tool for the job is Google Cloud IAM.